**Troubleshooting: retries on message threads (beta, Anthropic Go SDK)**

A message thread keeps its conversation on the server, and `thread.Messages()` shows the messages it holds. An automatic resume is the thread continuing a stopped turn on its own.

**The user's message appears twice after a retry.** When `Send` or `SendStreaming` fails, the thread may have kept your message. Compare the length of `thread.Messages()` before and after the call. If it grew, retry with a `Send` that has no messages, because sending the message again repeats it. If it did not grow, make the same call again.

**Output was billed twice, or a tool ran a second time.** This follows a failed automatic resume, or leaving the stream of one. Trying again in that state starts the call over, so output is billed again and tools can run again.

**The retry is missing settings from the original call.** After such a failure the thread keeps that call's container, plus its `System` and `Tools` if that call created the thread. Every other param and all request options must be passed again.

**The retry uses the container from the failed attempt.** If the failed call started that container, clear `thread.Params.Container` before trying again. When the container has `Skills`, set the field to just those `Skills`.

**A token was set on the thread.** Set it again in order to repeat a `Send` that had messages. Clear it if you replace the history.